A linked Console organization is the single Claude Console organization that receives the monthly API credits of a Claude Max, Ultra, or Team plan. Each plan has one such organization, and each organization takes credits from one plan. Subscribers can't switch the link themselves, and a later change means contacting support. The organization to select is therefore the one where the building will take place.